Day one on a greeting-card copywriting API, and the only engineer wants to ask Anthropic for sign-off immediately so that the clock starts. Nothing has been configured for the company yet, and she intends to script whatever is needed later.

The order on Claude Platform runs the other way. She is after a single user profile approved for her whole application under Enterprise Frontier Safeguards (EFS), which is open to a platform that answers No about its end users and holds the key and bucket. Before getting that profile approved, she sets up her organization, since that hasn't been done.

One part of the setup has a specified tool: the workspace step is done in the Claude Console. The Console might ask about end users when she creates the workspace with EFS on, and whether it asks decides how the profile gets created.